**Q: What does the "Verified" label on the Explanatory Output Style plugin actually tell me, and where is the plugin filed in the Claude marketplace?**

"Verified" is the plugin's developer tier. In the Claude marketplace, verified plugins come from developers whose identity Anthropic has verified, so the label on Explanatory Output Style tells you that Anthropic has verified who its developer is. As for placement, the plugin is listed under two categories, Engineering and Code. Its function is to add educational insights about implementation choices and codebase patterns to Claude's responses, recreating the deprecated "Explanatory" output style.